Marta, a freelance web developer, renamed a client folder from `shop-site` to `shop-site-v2` some weeks ago. With the job finished, she wanted to clear what her coding assistant had stored locally about it. She ran Claude Code's `claude purge` command, which clears local data, and it reported `Sessions stay for a folder with a similar name`.

The message means that sessions were left in place for another folder, which the message names. A similar name doesn't prove that the folder is the same project, so Marta has to check. If the named folder is this project's old path, she purges it directly:

```
claude purge <path>
```

Here `<path>` is the folder from the message. Marta recognizes `shop-site` as her project's former location, so she runs the command. If the folder had belonged to a different project, she would have left it alone.